File writes are matched through `Edit` rules, so a `Write(...)` entry in `permissions.deny` does not protect legacy code in the eyes of the code-modernization plugin. What does count as covering the `legacy/` folder is `Edit(legacy/**)`, `Edit(./legacy/**)`, `Edit(**/legacy/**)`, an absolute `Edit(//…/legacy/**)`, or a broader `Edit` deny. `Edit(/legacy/**)` qualifies in project settings files only; in user settings its leading slash anchors at `~/.claude`. These are the matching rules of Check 7 in the plugin's modernize-preflight command.